**Q: My check for "did Claude call anything besides `wait`?" looks only at tools that my own code executes. MCP connector and server tools aren't mine to run, so I skip them. Is that right?**

**A:** That filter is too narrow for async tools on the Claude Messages API. The check decides whether to hold the `wait` call, which means leaving it unanswered until something happens. A server tool call or an MCP connector call that has no result counts as another tool call when it's in the same response as `wait`. In that case, don't hold, even if one of your async calls is still running. A single message answers all of a response's calls, so holding `wait` would delay the other tool's first result. Extend your check to include those calls.